To speed up container builds, Lena planned to add her Claude Code runner's account to the `docker` group on a VM. For her cluster runners, she planned to mount the host's socket into the pod.

Both ideas break the host isolation required for self-hosted runners behind the self-hosted Agent Proxy, which is in public beta. A session runs as the runner's user, so host sockets must stay out of that user's reach.

On a VM, two lines in the example runner unit hide the host's sockets under `/run` and `/tmp`:

```text
TemporaryFileSystem=/run:ro
PrivateTmp=yes
```

Lena keeps those lines and leaves the user out of groups such as `docker`. For runners in Kubernetes or Docker, she mounts no host socket or folder, which rules out a `hostPath` mount, and she doesn't use the host's network.